**Judging whether a harness fix worked when conversations also change models**

After fixing history rewrites in a Claude agent, an eval run with `drop_block` (remove thinking that fails the preserved-thinking check) may still show lost blocks. Look at the entry type before blaming the fix. Blocks lost because the current model cannot read them appear as `model_binding_mismatch`; tally and report these on their own as lost reasoning. Blocks lost because the harness changed something already sent appear as `prefix_binding_mismatch`, and the fixed harness aims for none of those on the slice.